**Q: We run more than one identity provider. When someone signs in to Claude with SSO, can I tell from the audit data which IdP they came through?**

Yes. Query the Compliance API activity feed with `GET /v1/compliance/activities` and look at activities of type `sso_login_succeeded`. The `idp_connection_id` field names the identity provider connection the user signed in through.

Your parser has to tolerate two gaps. When the sign-in was not matched to one of the parent organization's identity provider connections, the field is `null` or missing. Activities recorded before the field was introduced omit it entirely. A missing value on an older record therefore says nothing about whether the sign-in matched a connection.

```
GET /v1/compliance/activities?activity_types[]=sso_login_succeeded
```